**The RT (Request Tracker) plugin for Claude**

RT (Request Tracker) is a plugin listed in the Claude marketplace. It takes the form of an MCP server, meaning that it offers Claude a set of named tools, and it connects Claude to a live RT (Request Tracker) instance. The connection runs through the REST2 API.

The marketplace listing describes five kinds of work that the plugin supports. The first is searching tickets with TicketSQL, and the second is reading a ticket's details and its history. The third is creating and updating tickets, the fourth is adding comments and replies, and the fifth is looking up queues and users.

Creating and updating reach beyond a ticket's basic content. In both operations the plugin supports custom fields, custom roles, links and date fields.

Four of the server's tools create or change tickets. Two of them correspond to the work of creating and updating, and the other two correspond to comments and replies:

```
create_ticket
update_ticket
add_comment
add_reply
```

Comments and replies are separate tools, `add_comment` and `add_reply`, rather than a single tool that handles both. In the same way, opening a new ticket and changing an existing one are divided between `create_ticket` and `update_ticket`.